**Q: The "Identity provider" setting on my Sign in with Claude app means the service my users log in through, I assume?**

It means something else: the issuer that signs your back end's tokens, such as AWS, Google Cloud, or Kubernetes. A confidential client that authenticates with a signed JWT gets that JWT, the client assertion, from this issuer. Select it on the app's **Client authentication** tab in the Claude Console. To add one, click **Register a new issuer**, fill it in, and click **Register**. You aren't limited to those three providers. Another OpenID Connect (OIDC) provider works as a federation issuer on one condition: it lets you set the JWT's audience. Signing in with Claude is a Beta Service whose behavior can change.